Andre manages Claude for a nonprofit whose Slack has a dozen channels with volunteers on guest accounts. He wants Claude to answer in #food-drive only and leave the other eleven as they are.

The control is **How should Claude work in channels with guests** in Claude Tag, Claude's Slack integration. To reach it:

1. Go to `claude.ai/admin-settings/claude-tag`.
2. Open the **Channels** tab under **Claude's access**.
3. Select the channel, its workspace, or **Slack**.
4. Open the page's **Advanced** tab.

The selection in step 3 is the scope, and the value applies to every guest channel that scope covers. Choosing the workspace or **Slack** would reach Andre's other guest channels too, so he sets the value on #food-drive's own page. **Channel only** restores replies with channel-only access. **Full access** restores the scope's full access, and only an organization Owner can choose it.